**Comparison: the web side and the code side of Exa MCP**

The Claude marketplace on claude.com describes its Exa connector with a two-part phrase, "Web Search + Code Docs Search." The longer description in the listing, which calls the product Exa MCP, divides along the same line. The table sets the two halves side by side, using what the listing says about each.

| | Web side | Code side |
|---|---|---|
| Words in the tagline | "Web Search" | "Code Docs Search" |
| What Exa MCP is said to do | Provide real-time web searches and extract content from any URL | Find the best code examples and documentation |
| Where it is said to look | The web, and any URL for extraction | Billions of GitHub repos, docs sites and StackOverflow |
| How currency is described | "real-time" | "fresh coding context" |

The two halves differ most in how their reach is stated. For the web, the listing speaks broadly: searches happen in real time, and content can be pulled from any URL. For code, it names three kinds of places, which are GitHub repos (repositories), docs sites (documentation sites) and StackOverflow, and it uses the word "billions" for the scale of the search.

They have in common an emphasis on current information, expressed as "real-time" for web results and "fresh" for coding context. Words such as "best," "billions" and "any" belong to the listing's description of Exa MCP and are its claims. Both halves come in the same connector, which can be added to Claude from the marketplace page.